**Q: A group and a role called "Smart Reports delegates" showed up in our Claude Enterprise org and nobody remembers creating them. What are they? Should I tidy them up?**

Leave them as they are. Smart reports creates both automatically the first time someone saves a delegate, meaning a person allowed to run smart reports for an assigned scope without being an admin. The two items are:

- a group named **Smart Reports delegates**
- a custom role with the same name, assigned to that group and holding the **Smart Reports delegated admin** permission

Each person added through **Manage access** is placed in the group, and that membership is how they get permission to run reports. Editing these roles manually is not recommended.